Messages flagged by automated safety monitoring are reviewed on Claude Platform on AWS through the Safety Cases API, and access belongs only with principals trusted to handle all of the organization's Safety Cases and flagged messages. Four IAM actions control that access: `RevealAccountComplianceReviewCases`, `RevealAccountComplianceReviewNotices`, `RevealAccountComplianceReviewItem`, and `RespondToAccountComplianceReviewCase`. An administrator looking for a managed policy that already bundles them will find exactly one, `AnthropicFullAccess`.